**Funny situation: Claude asked to write a file and read it back in the same turn, I ran both at once, and the read blew up because the write hadn't finished. What do I send back?**

Report the failure as it happened. In Claude API tool use, when you run a batch in parallel and a call fails because its prerequisite hadn't completed, return that call's `tool_result` block with `is_error: true` and the natural error message, meaning whatever error your read tool produced. Claude will reissue the call on the next turn.

Put the error result in the same user message as the write's result, each matched to its call by `tool_use_id`. If such collisions are frequent, you can run batches sequentially instead, or add "Only batch tool calls that are independent of each other." to your system prompt.